**Raw HTTP or the Python SDK: two ways to read effective spend limits**

Both routes reach `GET /v1/organizations/spend_limits/effective`, part of the Spend Limits API for Claude Enterprise organizations (not Claude Console ones). Both need an Enterprise Admin API key with `read:spend_limits`. The response lists each current member once in `data`, with `scope`, `actor`, `amount`, `currency`, `period`, `source`, `spend_limit_id` and `period_to_date_spend`. The `actor` object has type `user_actor` and includes `user_id`, `name`, `email_address` and `deleted`, and `source` shows where the limit was resolved, for example `{"type": "seat_tier", "seat_tier": "enterprise_standard"}`.

**Over HTTP**, the caller does the bookkeeping. It adds the `anthropic-version` header to every request. It receives up to `limit` rows, returns the top-level `next_page` cursor unmodified as `page`, and finishes when that cursor is `null`. `GET /v1/organizations/spend_limit_increase_requests` pages the same way. Filters must stay fixed during a sequence: reusing a cursor after changing `user_ids[]`, `period[]`, `status[]` or `actor_ids[]` returns a 400, "cursor does not match current query parameters", and the remedy is to begin again from the first page.

**With the Python SDK**, the version header is sent automatically and iteration fetches later pages:

```python
import anthropic

client = anthropic.Anthropic()

for effective_limit in client.beta.organization.spend_limits.effective.list(limit=20):
    scope = effective_limit.scope
    if scope.type == "user":
        amount = effective_limit.amount or "unlimited"
        print(scope.user_id, effective_limit.period_to_date_spend, amount)
```

The `or "unlimited"` fallback reflects that a null amount in an effective row means the member has no limit.

On either route, error responses have the standard Claude API shape, and their body contains a `request_id` that belongs in any message to support.